Volunteers at a bird-survey project upload field notes, and a Python script on AWS should have Claude tidy them up. The maintainer has begun hand-signing HTTP requests so that the script can use the project's AWS credentials, and the signing code is already longer than the task itself.

The Python SDK has a client for Claude Platform on AWS, the Anthropic-operated route to Claude with AWS IAM access control and SigV4-signed requests. It installs as an extra:

```bash
pip install -U "anthropic[aws]"
```

```python
from anthropic import AnthropicAWS

client = AnthropicAWS()
client.messages.create(
    model="claude-opus-5-6",
    max_tokens=1024,
    messages=[{"role": "user", "content": "Hello"}],
)
```

Called with no arguments, `AnthropicAWS()` takes the region from `AWS_REGION` and the workspace ID from `ANTHROPIC_AWS_WORKSPACE_ID`. Both are required and neither has a default. The model ID is the bare first-party string, without a provider prefix.